**Q: Which fields is Claude Mythos 5 supposed to be strongest in? I assumed it was purely a security tool.**

Security is one of two fields. Anthropic describes Claude Mythos 5 as the most capable model for cybersecurity and biology research, so biology research is part of its billing too. That description comes with a condition: verification is required to use the model. Only organizations verified through Anthropic's verification programs, such as the Cyber Verification Program, can get Claude Mythos 5, and an organization requests access by applying to the program that covers its use case. Note also that Claude Mythos 5, released June 9, 2026, has a successor: Claude Mythos 5.2 is the current Mythos model.